**Full list of what has no project ID?**

*Usage and Cost Analytics API, beta header `analytics-usage-cost-2026-08-24`. I need a legend for the blank bucket.*

In this beta report, when it's grouped by both project and project tag, rows with no project ID hold six kinds of usage and cost:

1. Usage outside a project.
2. Usage from products that don't record a project.
3. Most usage from before reporting by project was available to your organization.
4. Some usage that had no project assigned when it occurred.
5. Some usage for projects that a person can't open.
6. Part of each claude.ai Research run's cost.

Keep "most," "some" and "part" in your legend, since items 3 to 6 don't cover all such usage.